A two-person studio localizes a mobile game with an agent that spreads the text across many helpers. After a patchy result, they want to know how the work was divided, without spending anything more on the session.

For a dynamic workflow run in Claude Managed Agents (beta), where the agent writes its own plan of phases, three things can be read without a paid turn. The `workflow_run.created` event gives the run's phases. Each thread, meaning each helper's separate event stream, shows its first input as an `agent.thread_message_received` event on its own stream. For an agent that the workflow defined, the `system` field on the thread's `agent` holds its system prompt.

Taken together, these show how the localization was split and what each thread was first told. The studio should read them first, since reading the workflow itself takes a paid turn.